**Checklist, please: access and tooling for becoming an EFS platform on Amazon Bedrock.**

Five items are required for an Enterprise Frontier Safeguards (EFS) platform:

1. Your Anthropic and AWS account teams have given you permission to apply as a platform.
2. You have an Anthropic organization, and the `ant` CLI is signed in as an Organization Admin.
3. Your AWS CLI is version 2.42.0 or newer.
4. An AWS role has permissions that include `sts:GetWebIdentityToken` and `sts:TagGetWebIdentityToken`.
5. An AWS account is available to carry your customers' traffic.

Choose that last account carefully. It shouldn't be one with EFS on for your own traffic or one with zero data retention, since the setup disables EFS and Enterprise Data Controls there.